The `auto` permission policy in Claude Managed Agents has the server evaluate each tool call, and an evaluation that reaches no determination does not always end in a pause for approval. The server can deny the call instead, for example when the organization is out of credits or at a spend limit. The tool-use event then has a top-level `evaluated_permission` of `"deny"` and this `evaluation`:

```json
{"type": "auto", "evaluated_permission": {"type": "deny", "reason_code": "indeterminate"}}
```